A cabinetmaker must buy most of his lumber and hardware before a job starts. If a quote asks for less money up front than usual, he pays for those materials out of his own account.

The proposal-builder skill in Anthropic's Small Business plugin covers this in its gotchas file, which states that deposit terms are cash flow. A quiet drop from 50% to 25% on a material-heavy job can leave the owner financing the customer's equipment. Picking a reasonable-sounding deposit without checking the owner's normal practice is the mistake it names. Claude is told instead to pull terms from the owner's past proposals and flag any softening from that standard, as in the file's example:

```
Your usual deposit is 50%. I put 40% here since it's a repeat-adjacent
customer. Change it if you'd rather not.
```

The owner sees the lower figure and can restore the usual one.